A teaching assistant is preparing a lab where everyone runs teams of agents on one API key. He is concerned about the rate limit they all share and would like the worker agents to be lighter than the lead.

Every agent in Anthropic's "Ship Your First Managed Agent" workshop runs on `claude-opus-5-5`. Each agent has its own model, though, so the commander, which coordinates the incident, and the investigators, which each work one page, can be changed separately in `.env`. The variables are `SRE_COMMANDER_MODEL` and `SRE_INVESTIGATOR_MODEL`. To switch only the investigators, he sets:

```
SRE_INVESTIGATOR_MODEL=claude-haiku-5-5
```

According to the workshop's README, `claude-haiku-5-5` investigators are faster and cheaper, which helps when a room shares one key's rate limit.